Lena wants Claude Code to look at her pull requests and inspect some cloud resources. A colleague suggests adding a connector server for each service, but her laptop already has `gh` and `aws` installed, and she is trying to keep token use low.

She should prefer the command-line tools. In Claude Code, CLI tools such as `gh`, `aws`, `gcloud` and `sentry-cli` are more context-efficient than MCP servers, the connectors her colleague has in mind. Claude can run CLI commands directly, and they add no per-tool listing to the context.

The advantage holds even though Claude Code defers MCP tool definitions by default, because each server's tool names and instructions still enter context. For services where a CLI tool is available, Lena can simply ask Claude to use it and skip the extra server.